Attaching a Bundle, Claude Tag's named set of access for Claude, never sets a Slack channel up. The attach request has to identify the channel or workspace by its ID in the Claude Tag API, and only channels and workspaces that are already set up have such an ID. A Bundle can therefore be attached only to those. The Claude Tag API is in beta and is available to Claude Enterprise organizations only.